A franchise manager has been asked to order a run of flyers for his branch, and his head office wants two answers by the afternoon: the price and the arrival date.

Print.com BV built its Print.com connector for Claude with people like him in mind. The company names three kinds of user: print resellers pricing a job, franchise businesses ordering a run of flyers, and creative professionals ordering a banner. Print.com says the connector turns "what would this cost and when could it arrive?" into an answer the user can act on in a couple of messages. The manager describes the flyers to Claude, and the connector supplies real-time pricing for that configuration along with shipping estimates.